A game studio's internal dashboard shows all its Anthropic alert receivers in one table. During trouble with the studio's encryption key the whole table fails to load, although only one of five receivers was ever encrypted with that key.

This matches how organization webhooks, a Claude API beta (header `webhooks-2026-10-07`), behave while Anthropic can't use the default workspace's customer-managed encryption key. An endpoint depends on the key once the key encrypts any of its values. The failures differ in reach:

- Deliveries of every event type fail for dependent endpoints.
- Get and delete requests fail for dependent endpoints.
- List requests fail for all endpoints if any one depends on the key.
- Create, update, and replace-secret requests usually fail for all endpoints.

The dashboard calls `GET /v1/organizations/webhooks`, so one dependent endpoint breaks it. Creating a substitute endpoint usually fails as well until the key is usable.